Two lookups need editing in code that consumes the Claude Enterprise Analytics API on Anthropic API version `2026-10-21`. One reads a user's email from the per-user usage and cost reports, and the other reads the activity summaries. The old keys, `actor.email` and `summaries`, are left out of the responses silently, so requests keep succeeding while the values go missing. The email now lives at `actor.email_address`, and the activity summaries are returned under `data`.